At the top of each chat, insurance trainer Tobias pastes the same paragraph: write formally, assume the reader is a new claims handler, answer from the viewpoint of the insurance industry. He keeps it in a notes file and sometimes pastes an outdated version.

That paragraph belongs in the project instructions of a Claude project. Project instructions define how Claude should respond within that project. They can specify tone, expertise level, response style and desired outcomes, or simply give more context about what the project is meant to achieve. Asking for a more formal tone, or for answers from a specific perspective aimed at a specific industry, are typical uses. Tobias opens the project's instructions, enters his paragraph and saves it. From then on the instructions apply to every chat in the project, and they work alongside his user preferences.